Initialize, authenticate, loop on messages, clean up: those four stages take a Windows program from launch to streaming video into a Zoom meeting and back out. Initialization is `InitSDK(initParam)` with `strWebDomain = L"https://zoom.us"`. The loop uses `GetMessage`, `TranslateMessage` and `DispatchMessage`, and cleanup is `CleanUPSDK()`. In the authentication stage, shown below, a listener triggers the meeting join. This sequence is the Zoom plugin's Meeting SDK video bot example in anthropics/knowledge-work-plugins.

```cpp
CreateAuthService(&authService);
authService->SetEvent(new AuthServiceEventListener(&JoinMeeting));

AuthContext ctx;
ctx.jwt_token = L"your_jwt_token";
authService->SDKAuth(ctx);
```